Claude Mythos 5.2 and Claude Fable 5.2 have one spec sheet on the Claude API. The context window is 1M tokens, which is both the default and the maximum, and output tops out at 128k tokens. Both use the tokenizer introduced with Claude Opus 4.7. Adaptive thinking is always on for these models, and the effort parameter controls how deep the thinking goes.